"Which request was it?" That is the question a translation agency's engineer cannot answer. A subtitle job that uses Claude went wrong overnight, she wants to report the failure to Anthropic, and her logs hold only a filename and a rough time.

The value she should have recorded is the request ID. In the Anthropic Python SDK, each response object carries it as `_request_id`, taken from the `request-id` response header, and it is the thing to log when reporting Claude API failures to Anthropic. She adds one line to the job:

```python
import anthropic

client = anthropic.Anthropic()
message = client.messages.create(
    model="claude-opus-5-6",
    max_tokens=1024,
    messages=[{"role": "user", "content": "Translate into Spanish: The train is late."}],
)
print("request id:", message._request_id)
```

Her next report can quote an ID of the form `req_018EeWyXxfu5pfWkrYcMdjWG`. The underscore is no obstacle, because the property is public.